# How a Multiagent Session Is Organized in Claude Managed Agents

Claude Managed Agents, a beta feature of Claude Platform, lets one session contain several cooperating agents. The agent that hands out work is the coordinator, and the agents that receive it are subagents. Delegation happens inside a single session, and every agent in that session works in the same container and sees the same filesystem.

Context is separate even though the container is shared. Each agent runs in a thread of its own, which is a context-isolated event stream carrying its own conversation history. A thread takes its model, system prompt, tools, MCP servers and skills from the configuration of the agent that runs in it. A subagent therefore does not have to use the coordinator's model or tool set.

Threads persist. After a subagent has reported back, the coordinator can send it a follow-up, and the subagent still has its earlier turns available.

This arrangement explains why delegation keeps the coordinator's context small. A delegated piece of work starts in a fresh context window, several threads can run in parallel in the container, and the only thing that returns to the coordinator is each subagent's report. The pages and files that a subagent read along the way occupy that subagent's window.

| Shared by all agents in the session | Separate for each thread |
|---|---|
| Container | Conversation history |
| Filesystem | Model and system prompt |
| | Tools, MCP servers and skills |